A real estate listings portal sends one update that drops three outdated plugins from Claude's Slack setup and introduces a new one. The update fails, and the developer's log marks the three plugins as gone, on the theory that only the new one was rejected.

That log is wrong if the portal's Claude organization has restricted changes, meaning it can't add repositories, plugins, credentials, or domain entries to a Claude Tag Bundle. In the Claude Tag API (beta, Claude Enterprise only), a replacement of a Bundle's repositories or plugins that both adds and removes is refused whole, so the three plugins remain.

To remove them, the developer reads the current list and sends `plugin_ids` without the three and with nothing new. That is allowed for some restricted organizations, can return `403` under a customer-managed encryption key (CMEK), and always returns `403` under a restricted compliance configuration. Removed plugins might not be restorable.